**When the reference async loop is not enough for your request**

A request with only custom tools and the `wait` tool matches what the reference Python async tool loop for the Claude Messages API was written to manage: slow calls answered right away and completed later. Other contents change that. A response can, for example, have a call with no result that belongs to a server tool or the MCP connector. Extra handling is required, and absent from the basic loop, for three features: server tools, the MCP connector and programmatic tool calling.